**Can a later deny undo an earlier allow in the Managed Agents Python loop?**

It cannot. When a processed `allow` for a tool call is followed by a `deny`, Anthropic's Python reference tool loop for Claude Managed Agents (beta) keeps the `allow`; in the reverse order it keeps the `deny`. Whichever `user.tool_confirmation` was processed first is the decision, whoever sent it. Only a tool result event replaces that decision, always with `"closed"`. Because a script holding an API key, a Claude API access token or a self-hosted worker's cloud credentials can approve its own call, keep those out of its reach. The loop (Python 3.11+, `anthropic` 2.19.0+) enforces first-wins with:

```python
states.setdefault(event.tool_use_id, event.result)
```